Aisha works the chat queue for a design application and worries about bothering specialists with questions she could handle herself. A customer has just asked which file formats the app can open, and she wonders whether she may simply reply.

The `/customer-research` skill in Anthropic's customer-support plugin lists the circumstances for answering directly:

- Official documentation clearly addresses the question.
- Multiple reliable sources corroborate the answer.
- The question is factual and non-sensitive.
- The answer doesn't involve commitments, timelines or pricing.
- Similar questions have been answered before with confirmed accuracy.

A file-format question is factual and non-sensitive, and it promises nothing about dates or cost. If the product docs cover it clearly, it fits the direct-answer list. Had the customer asked when a new format would arrive, the reply would involve a timeline and fall outside that list.